The Model deprecations page, at https://platform.claude.com/docs/en/about-claude/model-deprecations, lists all of Anthropic's API deprecations and gives recommended replacements alongside them. It exists because Anthropic regularly retires older Claude models as safer and more capable ones launch. Developers building on Claude Platform on AWS are pointed to this page as a next step.